**Equipping a Claude coding assistant**

Consider what a coding assistant on the Messages API has to do. Issuing shell commands in a session that retains state between them is handled by the bash tool. Executing Python or Bash code inside a sandboxed container falls to the code execution tool. Opening, creating and changing text files uses the Anthropic-defined text editor tool. Saving information in a directory of memory files and reading it in later conversations relies on the memory tool.